**Tracking in-place replacement of project document content**

Replacing an existing Claude project document's content in place has its own activity type in the Compliance API. Every such record names the document (`claude_project_document_id`, like "claude_proj_doc_01HX...") and its project (`claude_project_id`, like "claude_proj_01HX..."). Depending on the case, it may add a `filename` and an `inference_hooks_not_checked_reason`, which appears when the new content was saved without an Inference hooks verdict. These records are `ClaudeProjectDocumentUpdated` objects with the type `claude_project_document_updated`.

```
GET /v1/compliance/activities?activity_types[]=claude_project_document_updated
```